**Where does failure info show up when I retrieve a deployment run from the Claude API?**

Look at the `error` field. A Managed Agents deployment run is the record of one deployment execution, and it notes whether session creation succeeded or failed. In a response from the beta Get Deployment Run endpoint, `GET /v1/deployment_runs/{deployment_run_id}`, `error` is an object with two keys, `message` and `type`. The example response shows this value:

```json
{
  "message": "message",
  "type": "environment_archived_error"
}
```

Here `"environment_archived_error"` is the example's error type, and `"message"` is placeholder text. Keep in mind that the run does not track the session's lifecycle, so it is not the place to follow what a session does after creation.